A ramp limit restricts the speed at which an Anthropic organization's token usage on a given model can increase. Claude Models on Google Cloud (Anthropic managed), where Anthropic runs the Claude API behind a Google Cloud project, is subject to ramp limits as well as to its rate limits. A developer planning capacity on this offering has both constraints to account for.